# How ASAPP Came to Use Claude: A Sequence of Stages

ASAPP has worked for over a decade to transform contact centers with AI. Anthropic's Claude Platform case study on the company traces how it came to run its customer service solutions, including its GenerativeAgent product, on Claude.

**Stage 1: the first provider.** ASAPP began with a different foundational AI provider and ran into limitations. To use that provider's models, ASAPP had to build complex processes that identified sensitive information and removed it before a request went out over the public internet. When a response came back, the removed information had to be reinserted.

**Stage 2: the cost of redaction.** Removing sensitive details in this way, known as redaction, harmed results. Michael Griffiths, Senior Director, Data Science at ASAPP, explained: "This redaction process introduced errors that impacted the quality of our AI interactions." He added that "The modified text made it harder for the AI to reason correctly and generate appropriate responses." The problem was especially acute in customer service, where personal information must be handled accurately.

**Stage 3: the move to Amazon Bedrock.** ASAPP searched for a more secure option and arrived at Claude in Amazon Bedrock. With that change, the company no longer needed a pipeline for redacting sensitive data.

**Stage 4: results in production.** After the switch, the case study reported that Claude delivered a 25-40% boost in key business outcomes for GenerativeAgent compared to other AI models. That range was measured in production and varied by use case. The case study does not name the Claude model version behind the figure.